**Having Claude Code write a commit message in your style**

A developer doesn't have to write the commit message by hand after finishing a change in Claude Code, since Claude can generate one that follows the developer's own style. The request comes after the code has been reviewed by a subagent, an agent without the bias the main agent might hold from the session. In the Explore, Plan, Code, and Commit workflow, this task belongs to the Commit step.